**Lab notebook: stepping a ticket classifier down a Claude tier**

*An illustrative log for a Claude API job that labels a large volume of support tickets, with labels checked against an eval.*

**Entry 1.** Staying on the current model for now. I ran an effort sweep, trying each level of the setting that trades cost for intelligence. A tier drop is warranted only if `low` passes the eval.

**Entry 2.** `low` passed, so I am dropping one tier and no more. Skipping tiers would break the rule of one notch at a time against the eval.

**Entry 3.** Before sending requests, I checked what the target tier accepts. Our code sends a `thinking` configuration that a lower tier may reject, so it got particular attention, along with the supported effort levels.

**Entry 4.** My draft change carried `low` over from the previous model. I removed it. The default and the supported range vary by model, so effort resets to the new tier's default and the sweep works downward from there. Had this tier lacked `effort` support, there would have been one configuration to evaluate: its single default.

**Entry 5.** If `low` passes here as well, the next tier down is the smallest Claude model. Ticket labeling has the right shape for it, with high volume and checkable outputs. Accuracy needs watching, though. In Anthropic's runs on knowledge questions, the smallest model cost a fraction per question of the model one tier below Claude Fable 5.1 and was markedly less accurate. Our separate long-running agent is not a candidate, since the smallest model does not fit long agentic loops.

**Entry 6.** Note for the write-up: below the smallest model there is no cheaper tier, and I will record the model lever as exhausted at that point.